**Per-skill size limits (MCP Skills extension)**

The per-skill limits of the MCP Skills extension (`io.modelcontextprotocol/skills`) are 512 files or 16 MiB, and `SKILL.md` counts toward both. Servers SHOULD NOT exceed them. Hosts MUST support skills up to these limits. Support for anything larger is optional: hosts MAY handle bigger skills but are not required to.